**The "MCP Tools Used" heading in a plugin command**

"MCP Tools Used" is a documentation block that the mcp-integration tool-usage guide, in Anthropic's plugin-dev toolkit for Claude Code, recommends placing inside a plugin command. It lists each Model Context Protocol (MCP) tool with its purpose and notes prerequisites such as authentication.

```markdown
## MCP Tools Used

This command uses the following Asana MCP tools:
- **asana_search_tasks**: Search for tasks matching criteria
- **asana_create_task**: Create new task with details
- **asana_update_task**: Update existing task properties

Ensure you're authenticated to Asana before running this command.
```